**Confirming that an upload just landed**

Right after sending a file to the Claude Files API, a Python developer may want to see it among the stored files. Because listings put the newest files at the top, the first page is the place to look. Older files on later pages can be reached with the auto-pagination helpers that the Python SDK includes. Creating a client and requesting that first page takes the `list` method on `client.files`:

```python
client = anthropic.Anthropic()
files = client.files.list()
```